**Q: I passed `limit=10` to the Python SDK's analytics usage call and my loop printed far more than ten rows. Bug?**

```python
client = anthropic.Anthropic()

rows = client.beta.organization.analytics.usage.list(
    starting_at="2026-09-01T00:00:00Z",
    ending_at="2026-09-08T00:00:00Z",
    time_bucket_width="1d",
    group_by=["model"],
    limit=10,
)

for row in rows:
    print(row.usage.total_tokens)
```

That's expected behavior. In the Usage and Cost Analytics API (beta), `limit` controls how many rows go in each page, and it places no cap on the total. While you iterate, the SDK requests the remaining pages for you, so the loop continues past row ten whenever more results exist. The `ant` CLI pages through results in the same way. If ten rows are all you want, exit the loop yourself after the tenth.